Typing `/deploy` in Claude Code can run a skill that is named `deploy` on your claude.ai account, as long as no other command uses the name `deploy`. Local skills derive their commands from a directory name or a frontmatter `name`, and custom commands from a file name. Here the command simply matches the name stored on the account, which is the naming rule for skills synced from claude.ai.